**Q: I'm new to this and building my first agent that clicks around a screen. Which Claude model should I pick?**

For most tasks, Anthropic recommends starting with Claude Sonnet 4.6. Its May 13, 2026 guide "Best practices for computer and browser use with Claude" describes Sonnet 4.6 as the best balance of clicking accuracy, reasoning and cost. Choose Claude Opus 4.7 when you want stronger reasoning, particularly if your source images are high resolution. Claude Haiku 4.5 is the option the guide names for cases where latency is the priority.

Advanced workflows may benefit from combining models in an orchestrator + sub-agent pattern. In that arrangement, a reasoning model handles planning and decision-making, while Sonnet or Haiku executes the mechanical clicking steps.